**Who decides how long an MCP webhook subscription lasts**

An MCP client that registers a callback URL for events can propose a lifetime, but the server has the final word. This negotiation happens at subscribe time for each webhook subscription, as specified by the MCP Events Extension in SEP-3415, a Final proposal created on 2026-10-05. The proposal travels in the `ttlMs` parameter of `events/subscribe`. The decision comes back in the response field `refreshBefore`, which is the grant the client must go by even when it differs from what was asked.